**`SearchResultBlockParam`: source, title, content, citations**

`anthropic.SearchResultBlockParam`, the Anthropic Go SDK's struct for a Claude API `search_result` block (text the developer retrieved), takes four fields. `Source` is a string such as a URL. `Title` is a string naming the passage. `Content` carries the retrieved text as text blocks. `Citations` holds the citation config.

```go
&anthropic.SearchResultBlockParam{
    Source:    "https://docs.example.com/auth",
    Title:     "Authentication",
    Content:   []anthropic.TextBlockParam{{Text: "Send the API key in the Authorization header."}},
    Citations: anthropic.CitationsConfigParam{Enabled: anthropic.Bool(true)},
}
```

This pointer is assigned to `OfSearchResult` on `anthropic.ContentBlockParamUnion`.